**Q: Checking my understanding: the legal-clinic plugin's intake summary leaves the choice to accept a client with the student and professor. True?**

True. The summary from the `/legal-clinic:client-intake` skill, in Anthropic's claude-for-legal repository, says so in its closing section: "This summary does not decide whether the clinic takes this case." It assigns that to the student's analysis and the professor's judgment, and describes its own role as structuring what the client said. The same holds for cross-practice-area flags, which are issues outside the intake's primary area, such as an immigration concern raised in a housing intake. Each is marked `[UNCERTAIN: whether clinic handles this or refers — professor call]`.